Prompt complexity, network conditions, hardware capabilities, and model size can each change how soon a language model begins its answer. A developer examining why Claude's output starts later in one setup than in another has these four among the factors to consider. The measurement they affect, running from receipt of the prompt to generation of the first output token, is time to first token (TTFT).